`/opt/cma-server/bin/linux_amd64/cma-server` is the location of the server binary when self-hosted Claude Managed Agents runs on Docker Compose. An Arm host uses `linux_arm64` in place of `linux_amd64`. You need this path to run `check-mail`, the subcommand that sends a test email and reports whether the SMTP server accepted it:

```bash
docker compose exec cma-server /opt/cma-server/bin/linux_amd64/cma-server check-mail \
  -config /etc/cma-server/config.yaml -to user@example.com
```

Replace `user@example.com` with the address of the recipient you want to test.